A concert-ticket reseller's agent should refresh venue seating notes every morning. Four mornings in a row nothing was produced, yet the job never stopped itself, and each attempt shows `session_creation_rejected_error`.

The job is a Claude Managed Agents scheduled deployment (beta header `managed-agents-2026-04-01`), created with `async_tools: {type: "enabled"}`. That setting gives each run's session async tools, which change how a client answers calls. A run that can't have async tools fails with `session_creation_rejected_error`. Unlike an archived environment or vault, this failure doesn't pause the deployment, so the schedule keeps firing and a monitor that watches only for pauses misses the problem.

When runs keep failing this way, update the deployment with async tools turned off:

```json
{"async_tools": {"type": "disabled"}}
```

No unpause is needed, since the deployment was never paused.